# Questions and answers: when the conversation itself stops Claude Code's auto mode classifier

Auto mode sends the conversation to a classifier model to get a decision on an action. Either the content or the length of that conversation can prevent a decision.

**My denial mentions "a safety check separate from auto mode". Was the action judged unsafe?**
No. Something already in the conversation triggered a safety filter on the API when the classifier request was sent. Claude Code denies the action, tells Claude that this isn't a verdict on it, and directs Claude to other tasks.

**Will another attempt get through?**
It won't, because the same content triggers the filter again. Start a fresh conversation without that content or, in an interactive session, switch permission modes so you can approve the action at a prompt.

**Does a `-p` run report this differently?**
Sometimes. With `permissions.denyInsteadOfPrompting` off, an action requested by a background subagent can fail with an error result containing `Agent aborted: auto mode classifier request refused by the safety safeguard in headless mode`, and the subagent continues working. In the main conversation of the run, in interactive sessions and everywhere else, Claude gets the denial.

**Why did auto mode ask me to approve something by hand?**
Look for this message:

```text
Auto mode classifier transcript exceeded context window — falling back to manual approval (try /compact to reduce conversation size)
```

It shows when the conversation is too long for the classifier request and Claude Code can't compact it on its own. In an interactive session, approve or deny the action at the normal permission prompt, then run `/compact` so subsequent actions fit within the classifier window.